A product manager is preparing for a planning meeting about several applications her group owns. She wants to know whether Claude could be connected to something that covers how each application might be attacked.

That kind of analysis is a threat model, and the Pi Security plugin in the Claude marketplace includes three tools named for it:

```
pi_threat_model_app_get
pi_threat_model_app_section_get
pi_threat_model_apps_list
```

All three start with `pi_threat_model_` and refer to apps. The names point at three levels: `apps_list` uses the plural, `app_get` refers to one app, and `app_section_get` refers to a section. Pi Security's listing describes the product as an agentic product security platform, and she can connect it with the "Add to Claude" link on that page.